**Q: Claude Code refuses the name of a marketplace I declared inline in my settings file. My plan is to remove it first and then rename it. Is that fine?**

Reverse the order if you want to keep it. For a marketplace that a settings file declares inline with `"source": "settings"`, removing the marketplace also deletes its entry from your settings files, so the entry you meant to rename would be gone.

Rename it under `extraKnownMarketplaces` first, and only then run `claude plugin marketplace remove <old-name>`. That removal also uninstalls the marketplace's plugins and deletes their data, options, and secrets where it can, so you install them again from the renamed marketplace after restarting. Claude Code v2.1.292 or later lists the renaming steps in the error message.